Marcus coaches a high school debate team. A tournament is set for specific dates, the school has given him a fixed amount per night, and the students hope to visit a museum while they are in town. He wants a hotel search that takes all of that into account at once.

The Wyndham Hotels and Resorts plugin for Claude accepts these kinds of criteria. According to its Claude marketplace listing, users can search by destination, budget, travel dates, local attractions and more, and can find hotels "the way you naturally talk." The listing also says users get personalized recommendations tailored to their needs. Marcus can name the city, his nightly limit, the tournament dates and the museum in one plain request in Claude.